**How do I get the auth link for an mcp-remote server in a Claude Desktop SSH session?**

These steps fit a Linux remote machine and a `claude_desktop_config.json` entry on your computer that runs `mcp-remote` without an `env` block. In a remote terminal, list your `mcp-remote` processes:

```bash
pgrep -u "$(id -un)" -af '^[^ ]*node [^ ]*/mcp-remote '
```

For each line containing your server's URL, run `kill` with the PID at the start of the line. In the same terminal, run the server's command from the config and leave it running, for example:

```bash
npx mcp-remote https://mcp.example.com/mcp
```

Open the link under `Please authorize this client by visiting:` in your computer's browser and approve the sign-in. The browser then redirects to an `http://localhost:` URL, which you copy and send back to `mcp-remote` to finish.